**Folder names that match themselves as patterns in srt**

In Anthropic Sandbox Runtime (srt), some characters in a folder name match themselves under the pattern reading: `*`, `?`, a `[` or `]` without its partner, and brackets that spell no set. Inside `build*`, `notes (draft?)` or `[user-id]`, the pattern therefore finds the path too. This shows in a deny ending in `/**`, which is applied as the pattern it is. On Linux each entry beneath the directory then keeps its own mask, and an `allowRead` beneath it opens only what is created later. The srt README advises writing such a deny without the `/**`.